A small script at a car-rental company assembles IAM role ARNs by gluing strings together, feeding an internal asset register. The roles belong to the storage behind a Claude-based reservation assistant, and the developer also looks up the key and region by hand.

The stack already publishes these values. The CloudFormation template for an Enterprise Frontier Safeguards (EFS) customer-held Amazon S3 bucket has eleven outputs:

- `BucketName`: the bucket.
- `BucketRegion`: the region shared by the bucket and the key.
- `KeyArn`: the KMS key that encrypts the bucket.
- `TemplateVersion`: the file's version, with the value `"2"`.
- One ARN for each of the seven roles: `IngestRoleArn`, `ReadRoleArn`, `MaintenanceRoleArn`, `MediaErasureRoleArn`, `VerifyRoleArn`, `TranscriptsRoleArn` and `ReviewRoleArn`.

The script can read these from the stack the company created with the file from the Claude Console's **Connect storage** dialog box. The copy Anthropic publishes is for review only.